Did the cleaned prompt actually cost more? In one measured experiment on a Claude-powered app, that claim could not be supported: both configurations with a cleaned-up prompt fell within the range that the incumbent setup itself produced on identical-config repeats, measured later. What did hold up was a missed forecast. A cut of about 32% had been predicted for the cleaned cell, and both cleanup cells came in over the top of the ranges recorded in advance, their pre-registered 80% cost intervals.